The `authorization_token` of a `github_repository` resource in Claude Managed Agents (beta) is never placed inside the session container. Instead, `git pull`, `git push` and GitHub REST calls against the attached repository are routed through a git proxy on Anthropic's side. The proxy injects the token after the request has left the sandbox. As a result, code running in the container, including anything the agent writes, cannot read or exfiltrate the token.